**Inspecting a file-name search in Claude Code**

When Claude Code looks for files by wildcard, such as all TypeScript files matched by `**/*.ts`, a PreToolUse hook can examine the request before it runs. The wildcard expression is in `tool_input.pattern`. The directory to search is in `tool_input.path`, which may be absent; a call that leaves it out searches the current working directory. The tool that sends these two fields is `Glob`.

```json
"tool_input": {
  "pattern": "**/*.ts"
}
```

The call above has no `path`, so it covers the current working directory.